A wedding-planning assistant accumulates months of back-and-forth, and its owner wants to stop resending every piece of Claude's past reasoning. The question is which pieces can go without spoiling the rest.

Preserved thinking on the Claude API, where replayed `thinking` blocks are verified against the conversation and the previous thinking block, permits three removals: from the start of the history (oldest first), from the end, or all of them. What remains must be an unbroken run of the original sequence. With blocks 1 to 6, keeping 3–6, keeping 1–4 or keeping none is fine; keeping 1, 2, 5 and 6 is not. The removed reasoning is lost, but the kept blocks stay valid. Adjacent thinking blocks within a turn go together or stay together, a turn whose `tool_use` still awaits its `tool_result` should keep its thinking, and removed blocks should not be put back.